# Worked example: asking a user to authorize GitHub access through MCP URL mode elicitation

Elicitation is the Model Context Protocol (MCP) feature that lets a server ask the user for something. SEP-1036, a Final, Standards Track proposal created 2025-07-22, added a `url` mode for interactions that bypass the MCP client. This example follows that accepted design, which is a historical record; the current MCP specification is authoritative.

An MCP server needs access to a user's GitHub repositories. The client is deliberately not the party that runs this OAuth flow. If the client obtained user tokens from a third-party authorization server, the MCP server would become a token passthrough server, which is explicitly forbidden. Payments follow similar reasoning, since MCP clients are not meant to take on PCI-compliant payment processing.

**1. The server sends the request.**

```json
{
  "jsonrpc": "2.0",
  "id": 3,
  "method": "elicitation/create",
  "params": {
    "mode": "url",
    "elicitationId": "550e8400-e29b-41d4-a716-446655440000",
    "url": "https://github.com/login/oauth/authorize?client_id=abc123&state=xyz789&scope=repo",
    "message": "Please authorize access to your GitHub repositories to continue."
  }
}
```

The request MUST carry `mode: "url"` and three strings. `url` is the address the user should visit, `elicitationId` uniquely identifies this elicitation, and `message` tells a human reader why the step is needed.

**2. The client answers.**

```json
{
  "jsonrpc": "2.0",
  "id": 3,
  "result": {
    "action": "accept"
  }
}
```

The other possible actions are `"decline"` and `"cancel"`, the same three choices that form elicitation offers. Here `"accept"` records the user's consent and nothing more. The authorization happens out of band, so the client cannot yet tell whether it succeeded.

**3. The server reports completion.** When the out-of-band interaction finishes, the server SHOULD notify the client so that it can react programmatically:

```json
{
  "jsonrpc": "2.0",
  "method": "notifications/elicitation/complete",
  "params": {
    "elicitationId": "550e8400-e29b-41d4-a716-446655440000"
  }
}
```